"I deleted that session myself, so why isn't it in the output?" The question comes from an engineer on a board-game company's rules-testing agent, who is hunting for files to save before upgrading Kubernetes-hosted servers from release 0.16.0.

In self-hosted Claude Managed Agents, an upgrade from 0.16.0 or earlier can permanently delete the `/workspace` volumes of deleted sessions or of sessions lost in a restore. The engineer searched the log of the dispatcher, which manages an environment's sandboxes (`cma` stands for the environment's namespace):

```bash
kubectl -n cma logs deployment/cma-dispatcher --since=6m \
  | grep "could not check the claim's session" | grep "403 Forbidden"
```

Every line that matches identifies one session, whose ID follows `session_id`. These lines are written every 5 minutes, so an absent session calls for waiting and then rerunning the same command. Copying the needed files must happen before the old release stops.